**`display_name` in a returned `BetaTunnel`**

`display_name`, as it appears in a `BetaTunnel` object returned by the Claude API, is the human-readable name of an MCP (Model Context Protocol) tunnel, 1 to 255 characters long. Its type is string or null, and it is null in two cases: when the name is unset and when the name is withheld. The Tunnels API is in research preview, requires the `anthropic-beta: mcp-tunnels-2026-06-22` header, and may change without a deprecation period.